**Replacing the `toArray()` alias in PHP SDK code**

Code that called `toArray()` as an alias to `__serialize()` should use `toProperties()` in the Anthropic PHP SDK, because the alias was considered confusing and was removed on 2025-11-24. Two other breaking changes landed that day: a redesign of the client's methods, and the exposure of services and service contracts. Real enums, raw methods and raw response support were added as well. The release was version 0.4.0.